A catalog-tagging pipeline for an online furniture store treats every 429 from the Claude API alike: wait a little, then send again. Near the end of a heavy month it loops for hours without a single success.

The pipeline may have reached the monthly spend cap of the organization's usage tier. That condition returns 429 `rate_limit_error`, just as a rate limit does, but it behaves differently in two ways. The response has no `retry-after` header, the header that otherwise tells a client how long to wait. Requests also keep failing until access resumes, so short waits accomplish nothing.

To tell the spend cap from a rate limit in code, the developer checks the error code in the response. With that branch in place, the pipeline can back off and retry for a rate limit, and can pause the job and alert someone for the spend cap.